Support tickets at a bookkeeping startup keep saying the same thing: "the assistant stopped and told me nothing." The developer wrapped his event loop in `try`/`except`, but the loop itself only looks for the agent's replies, so he has no explanation to show users or to log.

A session in Claude Managed Agents (beta) reports errors as an event on the session event stream, with the type `session.error`. The loop needs a branch for it. In Python, the message can be read defensively, with a fallback in case `event.error` is empty:

```python
for event in stream:
    if event.type == "session.error":
        error_message = event.error.message if event.error else "unknown"
        print(f"\n[Error: {error_message}]")
        break
```

Here `stream` is the object opened with `client.beta.sessions.events.stream(session.id)`. The branch prints the error's message, or "unknown" when there is no error object, and leaves the loop.